# Worked Example: A Brand Owner Researches a Name With GleanMark

Brand owners are one of the four audiences for which the GleanMark plugin for Claude is built, alongside trademark attorneys, paralegals and researchers. Consider a hypothetical owner who is weighing a new product name and works through the kinds of questions that GleanMark's listing says Claude can take.

**Step 1: availability.** She asks Claude whether the name is already taken in her category.

**Step 2: ownership.** Suppose a similar mark turns up. She asks who owns it, then how often that owner opposes other applications.

**Step 3: refusals.** A related application was refused, so she asks why.

**Step 4: filing activity.** To understand the field, she asks how many applications were filed in a given year and who the top filers are in her class. The plugin has two counting tools among its set, `count_filings_by_period` and `count_trademarks_by_attributes`.

**Step 5: evidence.** The plugin also includes three tools whose names end in "evidence": `get_coexistence_evidence`, `get_crowded_field_evidence` and `get_disclaimer_evidence`. Their names point to coexistence, crowded fields and disclaimers as the subjects.

**Step 6: references.** GleanMark's results cite real serial and registration numbers from the USPTO, the United States Patent and Trademark Office, and they carry links to gleanmark.com. She collects those numbers and links so that a trademark attorney can look at the same filings she saw.